Turning on data retention for a workspace, a setting found under Manage and then Privacy controls in the Claude Console, fixes a requirement of one of Anthropic's verification programs. Once the setting is on, the organization Admin selects "Rerun," and the program's status for that workspace becomes Active. The program with this data retention requirement is the Cyber Verification Program, which the organization must already have been granted.